**`provider_not_allowed` (HTTP 400)**

`provider_not_allowed` is returned by the Claude API's beta Create External Storage endpoint, `POST /v1/organizations/external_storage` (beta header `efs-2026-10-01`), when the request can't use External Storage on the cloud provider it names. External Storage is a bucket in the organization's own cloud account, and the provider is chosen by `provider_config.type`: `"aws"` for Amazon S3 or `"gcp"` for Google Cloud Storage. The code sits in `error.details.error_code`, the HTTP status is 400, and the error's message explains the reason.